Tomás wants to open a second barbershop across town and has heard that the zoning rules may have changed. He isn't sure what to ask an AI tool. The policy and legislation tracking exercise in Claude Academy's AI Fluency for Small Businesses course has him identify four things before writing a detailed prompt:

1. The specific regulation, policy or trend he wants to understand.
2. His business context: what he sells or provides, where he operates, who his customers are, and why the topic matters to his operations.
3. What he needs to know, such as impact on his business model, compliance steps, deadlines, cost implications or competitive considerations.
4. The time frame or geographic scope: local, state or federal, and whether recent changes in the past year are the focus.

He then builds the prompt from those notes and shares it with AI.